# Reading web search and web fetch results in the Claude Messages API (beta)

A response from the beta Claude Messages API (`POST /v1/messages`) holds its output in `content`, an array of blocks that each have a `type`. Web search and web fetch each report back through a block type of their own.

Web search produces a `web_search_tool_result` block. It has a `tool_use_id` string, an optional `caller`, and a nested `content` field. That nested field takes one of two shapes: an array of `web_search_result` blocks, or one `web_search_tool_result_error` object. A client that assumes an array breaks when the object arrives, so both cases need code.

Every entry in the array has these fields besides its `type`:

| Field | Type |
|---|---|
| `url` | string |
| `title` | string |
| `encrypted_content` | string |
| `page_age` | string or null |

When a search fails, the error object names the reason in `error_code`. Six values are possible: `invalid_tool_input`, `unavailable`, `max_uses_exceeded`, `too_many_requests`, `query_too_long` and `request_too_large`.

Web fetch follows the same outer pattern with one difference. A `web_fetch_tool_result` block also has a `tool_use_id`, an optional `caller` and a `content` field, but its `content` is a single object in both outcomes. It is either a `web_fetch_result` block or a `web_fetch_tool_result_error` block with an `error_code`. A test for "array or object" therefore separates success from failure for web search only. For web fetch, the inner `type` decides.

```python
# block is one parsed JSON entry from the response's content array
if block["type"] == "web_search_tool_result":
    failed = not isinstance(block["content"], list)
elif block["type"] == "web_fetch_tool_result":
    failed = block["content"]["type"] == "web_fetch_tool_result_error"
```